Under `limited` networking, a Claude Managed Agents job that reads from a known set of sites needs those sites entered twice. One place is `allowed_domains`, the web tool setting for sites known in advance. The other is `allowed_hosts`, which belongs to the environment. The tools themselves must also be chosen: both `web_fetch` and `web_search` should appear explicitly in the `configs` of `agent_toolset_20260401`, with `enabled: true` set only on whichever the job actually requires.